**The Excel Model Behind an Initiation Report**

The initiating-coverage skill, part of the equity-research plugin in Anthropic's anthropics/financial-services GitHub repository, has a quality control checklist covering two deliverables: a DOCX initiation report and an XLS financial model. The checklist spells out how that workbook is laid out, colored, linked and filled.

Layout comes first. The workbook should have 15+ tabs, and the checklist names them: Executive Summary, Assumptions, Historical Financials, Revenue Model, Operating Expenses, Income Statement, Balance Sheet, Cash Flow, Supporting Schedules, DCF Valuation, Comps Analysis, Precedent Transactions, Scenarios, Sensitivity Analysis and Charts.

Text color shows what kind of content a cell holds. Hardcoded inputs appear in blue, formulas in black, and links to other sheets in green. Borders, shading, and clear section headers and labels complete the formatting.

The model must also work as one connected system. When an assumption changes, the entire model updates. The discounted cash flow (DCF) valuation links to the assumptions and projections, the sensitivity tables work dynamically, all important cells and ranges are named, and the file contains no circular references or errors.

As for content, the model holds 3-5 years of historical data and 5 years of forward projections, running from FY+1 through FY+5. Revenue is broken down three ways: by product, by geography and by channel. Each financial statement has a required depth, with 40-50 line items in the P&L, 30-40 in the cash flow statement and 35-45 in the balance sheet.